**Q: We run on AWS and want to reproduce old results with Claude Sonnet 4 and Sonnet 4.5. Can Bedrock still serve both?**

Only one of them is listed for Bedrock. Both models are retired, but a retired Claude model may still be available on other cloud platforms, and the exceptions differ by model:

- **Claude Sonnet 4.5** remains on Amazon Bedrock (`bedrock-runtime`).
- **Claude Sonnet 4** remains on Claude Models on Google Cloud (Google managed).
- **Claude Opus 4.1** remains on both Claude Models on Google Cloud (Google managed) and Bedrock.
- **Claude Opus 4** remains on Claude Models on Google Cloud (Google managed).

For your case, Claude Sonnet 4.5 is reachable through `bedrock-runtime`, while the only exception listed for Claude Sonnet 4 is the Google managed offering.